**More patches per detail**

A tiny chart annotation covers few of the 28x28-pixel patches that Claude uses to see an image, so it may be too small to read. Enlarging the region gives the same annotation more patches. The best use of the budget is therefore to fill it: draw the region as large as the model's edge and visual-token limits permit (2576 pixels and 4784 tokens on high-resolution-tier models like `claude-sonnet-5`, 1568 and 1568 on the standard tier). This reasoning is behind the zoom tool in the Claude Cookbook, a Python recipe that returns each requested crop magnified to that maximum size.